The head of a regional sales team keeps his company's orders in Snowflake and his pipeline in Salesforce, and he does not write SQL. He wants one view that stays up to date without rebuilding it every Monday. Claude Dashboards, announced in beta on paid plans on October 8, 2026, is designed for this. He connects the company's data platform, which can be Amazon Redshift, BigQuery, ClickHouse, Databricks, or Snowflake among others, and asks his question in plain language, for example "Build a dashboard of this quarter's revenue by region." Claude pulls the answers from his data, builds the dashboard, and keeps it current as the data changes. Because Claude Dashboards also works with his other connectors, he can ask in the same way for a dashboard of his Salesforce opportunities.